`claude_code_self_hosted_orchestrator_last_poll_age_seconds` gives the seconds since the Claude Code self-hosted orchestrator last attempted a poll, whether that attempt succeeded or failed. The runner's identically named metric differs: it counts from the last success. Pair the orchestrator's series with `claude_code_self_hosted_orchestrator_connected` to catch polls that are failing. The orchestrator, which starts runners as sessions queue, waits on hook execution inside its poll loop, so set the alert above `--hook-timeout` plus a margin, around 90 seconds at defaults, rather than a flat 60. Self-hosted environments are in public beta on Team and Enterprise plans.